A history teacher wants Claude to produce a real Excel gradebook and a PDF handout, and he assumes he must first find and install some add-on for each file type.

He doesn't have to. Claude's file creation is powered behind the scenes by Skills, which are folders of instructions, scripts, and resources that Claude loads for specialized tasks. The ones he needs are Anthropic Skills: built-in Skills that Anthropic creates, tests and maintains. They include enhanced document creation for Excel, Word, PowerPoint, and PDF files.

Claude invokes Anthropic Skills automatically when they are relevant, so the teacher simply asks for the spreadsheet or the PDF in ordinary words. Skills are available on all plans, provided that Code execution and file creation is enabled, since they depend on Claude's secure sandboxed computing environment.